The Claude Security API identifies moved projects and moved findings by new IDs. When most Claude Enterprise projects went automatically from the earlier version of Claude Security to the latest version, both the projects and their findings received IDs different from the ones they had before. Anthropic stated this in the Claude changelog entry of November 23, 2026 on the earlier version's retirement.